A business reporter writing about AI in workplace chat tools wants to know how the chat company itself framed its partnership with Anthropic. When Anthropic announced its Claude and Slack integration on October 1, 2025, it quoted Rob Seaman, Chief Product Officer of Slack at Salesforce. He said: "Every company is on its way to becoming an agentic enterprise, where AI agents work hand-in-hand with humans." In Seaman's view, partnering with Anthropic to integrate Claude into Slack and Slack context into Claude accelerates that journey, "bringing best-in-class AI directly into the flow of work." The two directions he names match the two products launched that day: Claude in Slack, which adds Claude to a workspace, and the Slack connector, which lets Claude search Slack messages from the Claude apps. The reporter should attribute these statements to Seaman.